**A customer leaves and you want their record gone**

Offboarding an end customer from Claude Platform may include deleting their user profile, the `uprof_` record used to attribute their API requests. First find out whether that profile is attached to a workspace through the workspace's `user_profile_id` field. If it is, the order is fixed: archive the workspace, then delete the profile. The first step is permanent, since an archived workspace cannot be brought back.